Two teams at a retailer run nightly jobs against the same Claude Enterprise organization. One job reads Plugin details, the other checks who each Plugin is shared with. Each developer planned for a full allowance of their own, and with both jobs running at once they exceed the limit.

The limit on List Plugin Shares (`GET /v1/organizations/plugins/{plugin_id}/shares`) is 300 requests per minute, and it is counted per organization rather than per job. It applies to the organization the key was created in, or to the parent organization if the key has no organization of its own. All Plugins API `GET` and validation requests share that same limit.

The two developers need to keep their combined rate within 300 per minute, for example by staggering the jobs. Setting `limit` to `100` instead of the default `20` also cuts the number of page requests.